An operations developer at a newsroom gave his agent team a 60-second allowance for a fact roundup. The total time alone doesn't tell him whether the lead delegated late, one helper lagged, or the answer made the deadline.

`show_timeline` in the Python Claude Cookbook notebook "Multi-agent teams under latency pressure and budgets" (September 18, 2026) lays out the run's events in time order, using the log in the dict that `run_team` returns:

```python
result = await run_team(QUESTION, latency_budget_seconds=60)
show_timeline(result)
```

It prints when the lead spawned helpers and which ones, when each helper reported, and when the lead answered, each with its second count. If the run had a latency budget, a time allowance shown on the agents' clock line, the answer event also says how many seconds it came "inside the budget" or "past the budget". Without a budget, that comparison is left off.